Three hundred real-estate agencies have saved their Anthropic API keys in Jonas's listing-writer app. He wants to stop holding those keys but can't get every agency to switch on the same day.

Linked billing (beta) allows a gradual move. In this setup, a customer links its Claude Console organization through OAuth, the platform stores a connection ID instead of a key, and Anthropic bills the customer. A platform can keep offering customer API keys alongside it and migrate at its own pace. For each agency, Jonas follows this order:

1. Keep using the agency's API key until its connection ID is stored.
2. Mark the agency's requests as customer-paid.
3. Delete the stored API key and tell the agency that he did.

Only agencies whose Console organization is billed directly by Anthropic can make the move.